Stopwatch results are in for a cinema chain's app. One Claude call picks a genre tag for a search phrase, and at `low` effort it still misses the team's response-time target. Another call plans a group outing across showtimes, seats and prices.

The first call is the case for turning off thinking on the Messages API. With thinking off, Claude answers with no reasoning first, which saves time and tokens on short, routine tasks. The team has met the condition that justifies it for speed: a measurement showing that a short task remains too slow at `low` effort. They set `thinking.type` to the value their model accepts, such as `"disabled"` on Claude Haiku 5.5 or `"between_tools"` on Claude Sonnet 5.5, each at `high` effort or lower.

The outing planner should keep thinking on, because turning it off lowers quality on tasks with several steps.